**Spotting a full wipe of Claude Code team memory**

If a single request deletes the whole Claude Code team memory store for a scope, the compliance record of that change has `deleted_all` set to true. Because the boolean is required, it is present on every such record and can be checked directly. The record belongs to the activity type that the Claude Compliance API uses for updates to team memory shared with the organization, `claude_code_team_memory_updated`, which `GET /v1/compliance/activities` returns.